`k12-lesson-differentiation`, a skill in Anthropic's `anthropics/k12-teacher-skills` repository that produces below, at and above proficiency-level versions of a lesson, tells Claude how to direct students to parts of a page. Directions point to a named element, as in "the Evidence column," and never to a location, as in "the box on the right." This applies the skill's accessibility rule that position alone must not carry meaning on pages that get photocopied.